What if the number of the wrong Google Cloud project went into your registration for Enterprise Frontier Safeguards (beta) customer-owned storage? As long as the bucket isn't in use by any workspace, start over: remove Anthropic's record of the bucket and send a new Admin API registration with the right value. A wrong region or bucket name is fixed the same way. The record to delete is the External Storage.